**Code review: per-group Claude Code managed settings (Anthropic Python SDK, beta)**

The submitted module manages Claude Code managed settings for RBAC (role-based access control) groups through the beta sub-resource `client.beta.organization.claude_code.managed_settings.rbac_groups`. The first draft wrote a group's settings by calling a method named update, and it annotated the list results with the same type as a single retrieval. Both points need changes.

**Comment 1: the write method is `set`.** This sub-resource names its write operation `set(rbac_group_id, **params)` rather than `create` or `update`. It sends POST /v1/organizations/claude_code/managed_settings/rbac_groups/{rbac_group_id} and returns `BetaClaudeCodeRBACGroupManagedSettings`.

**Comment 2: list items are summaries.** `list(**params)` sends GET /v1/organizations/claude_code/managed_settings/rbac_groups and returns `SyncPageCursor[BetaClaudeCodeRBACGroupManagedSettingsSummary]`. That item type is different from `BetaClaudeCodeRBACGroupManagedSettings`, which comes from `retrieve(rbac_group_id)`, a GET on the {rbac_group_id} path. Code that needs the non-summary type for a group should call `retrieve`.

**Comment 3: deletion has its own return type.** `delete(rbac_group_id)` removes a group's managed settings with DELETE on the {rbac_group_id} path. The result is `BetaDeletedClaudeCodeRBACGroupManagedSettings`, so it should not share an annotation with `set`.

The revised version follows.

```python
groups = client.beta.organization.claude_code.managed_settings.rbac_groups

def write_settings(rbac_group_id, params):
    # BetaClaudeCodeRBACGroupManagedSettings
    return groups.set(rbac_group_id, **params)

def read_settings(rbac_group_id):
    # BetaClaudeCodeRBACGroupManagedSettings
    return groups.retrieve(rbac_group_id)

def summaries():
    # SyncPageCursor[BetaClaudeCodeRBACGroupManagedSettingsSummary]
    return groups.list()

def remove_settings(rbac_group_id):
    # BetaDeletedClaudeCodeRBACGroupManagedSettings
    return groups.delete(rbac_group_id)
```